Graham, the finance director at a bedding retailer, hears that the marketing team wants to run television ads by chatting with an AI. His worry is simple: could a casual message start spending company money?

Vibe.co, a self-serve streaming TV platform, addresses this in its Claude marketplace listing. According to Vibe.co, Claude only sees the advertisers that the user's Vibe login can access, and new campaigns are saved as drafts. Three actions always ask the user to approve before anything goes live or spends money: publishing a campaign, resuming a campaign and changing its budget.

In practice, a marketer on Graham's team who asks Claude for a new campaign gets a draft to review. If she then asks to publish it, or later to resume it or change its budget, she is asked to approve first.